Priya runs communications for a small logistics firm and writes most of its LinkedIn content herself. One week she needs a tutorial, the next a launch announcement, and she would like a single set of helpers that covers the whole range of unpaid posts. LinkedIn Posts Skills - Automations.app, a plugin listed on the Claude marketplace at claude.com, is aimed at this kind of work. It bundles 12 skills for LinkedIn organic posts, that is, posts published without paid promotion. By its listing, the skills cover editorial planning, thought leadership, tutorials, case studies, launches, carousels, media, polls and analytics. Both of Priya's jobs appear on that list, along with the planning that comes before posting. To get the plugin, she uses the "Add to Claude" link on its marketplace page.